`hover` is a mouse action in the Browser Automation Demo of Anthropic's claude-quickstarts repository. It moves the cursor without clicking, for tooltips and dropdowns, and accepts either an element reference (`ref`) or a `coordinate`. The demo's README notes that, for triggering hover states, `hover` provides functionality similar to the `mouse_move` action.